One target size that suits every named backup model is what the Claude API reports when an image fails its up-front check against a `fallbacks` list. Under default routing there's no list, and a candidate model is dropped if it would resize the image. Both behaviors of the server-side fallback beta apply to images that carry this setting:

```json
"oversized_image": "error"
```